Consent activities in the Compliance API Activity Feed come in two types, `user_consent_recorded` and `user_consent_revoked`. The feed, available at `GET /v1/compliance/activities`, includes one of them in a response only if it has an `organization_id`, the field that names the organization where an activity occurred. The date of recording plays no part: the condition applies equally to old and recent consent activities.